Not qualifying to run Covered Models under zero data retention (ZDR) still leaves choices on Claude Models on Google Cloud (Anthropic managed). A workload that needs ZDR can remain on a model free of the 30-day retention requirement that Covered Models like Claude Opus 5.6 carry, or the team can look at the other ways to use a Covered Model. To learn whether you qualify, and to request ZDR in the first place, contact your Anthropic account representative.